**Questions and answers about INC-2009 in Anthropic's oncall-kit**

*Did INC-2009 really happen?*
No. It is a fictional thread kept as a test fixture in the `oncall-kit` GitHub repository, Anthropic's reference implementation for putting Claude in a team's incident channel. The file is `test-fixtures/corpus/threads/INC-2009.md`, and its title labels it fictional. The names, timestamps and events in it are made up.

*What kind of failure does it portray?*
It portrays a continuous integration (CI) problem that arrives quietly. A build on trunk completes faster than it plausibly should, entire test suites appear to have been skipped, and the character who reports it writes "no alert fired that I can see."

*What turns out to be wrong, and how is it fixed?*
The thread gives the root cause as "skip-filter over-match; third occurrence", meaning the skip filter matched more than it should have and the problem had come up twice before. The remedy is a revert.

*Was that the responder's first theory?*
The first suspicion is runner capacity. One metric disposes of it: `runner.available` is flat, so the responder moves on.

*What evidence is gathered before the cause is named?*
Three checks follow the discarded guess, in order. The responder first measures scope, running `sum(ci.test.failures) by (pipeline)` to set 6 hours of failures against the previous day. Next comes a timeline check of the releases feed and of merges to `ci/` paths during the last 2 hours. Last, the responder reads one complete failure log from the log store instead of relying on its summary.

*When is the incident closed?*
The responder resolves it once metrics have returned to baseline, in a message marked +18m that follows the request for the revert.